A financial adviser prepares each quarterly review by looking up her technology stocks one at a time and pasting figures into a spreadsheet. Claude can gather that data through a FactSet integration. A portfolio performance review with Claude runs in three phases (Retrieve, Analyze, Create), and the Retrieve phase collects performance and fundamental data for every holding. Her prompt names the provider and the tickers together:

```
Using FactSet, retrieve the following for my technology holdings (MSFT, AAPL): ...
```

She then lists the metrics she wants. Two conditions apply. The necessary integration has to be enabled before she starts, and using a provider's data may require a separate subscription or API key from that provider. The workflow also assumes a project workspace in Claude, where she can upload reference documents such as previous analyses.